# User profiles in the Claude API

A platform that builds on the Claude API often makes requests on behalf of many different customers. A user profile, part of the beta API, is the record of one such entity. The entity may be an end-user of the platform's own product, or it may be a company to which the platform resells Claude access.

Profiles come from the beta Create User Profile endpoint, `POST /v1/user_profiles`. One call registers one end customer. The response is a `BetaUserProfile` object whose `type` is always `user_profile` and whose unique `id` begins with `uprof_`. That `id` is the value the platform sends on the later requests it makes for this customer.

Attribution happens through a request header. A Messages request, a Message Batches request or a token counting request can carry the profile's `id` in `anthropic-user-profile-id`, which attributes the request to the entity behind the profile.

Two optional body parameters describe who that entity is:

- `access_type` states how the platform uses the API for the entity. The default, `application`, means the profile stands for an individual end-user of the platform's product. The other value, `passthrough`, marks a company that receives resold Claude access.
- `name` holds the real-world name of the individual or company, from 1 to 255 characters. Every kind of profile may omit it. On a `passthrough` profile it is the name of the company receiving the resold access, where that name is known.

```json
{
  "access_type": "application",
  "name": "Dana Reyes"
}
```

The returned profile reports `access_type` as well, with one exception: under the legacy `user-profiles-2026-03-24` beta header the field is absent from the response.